**Meeting Prep Agent: An Overview of the Plugin**

Meeting Prep Agent is a plugin listed in the Claude marketplace on claude.com. Its listing sums up its purpose in one line: "Briefing pack before every client meeting." Five named components come with it: client-report, client-review, investment-proposal, pptx-author and meeting-prep-agent. The last of these shares its name with the plugin itself.

The meeting-prep-agent component is the part that matches the tagline most directly. Before a meeting with a client or a prospect, it builds a briefing pack from four kinds of material. The first is the relationship history drawn from the CRM. The second is the holdings and recent activity. The third is market context, and the fourth is a suggested agenda for the conversation. The listing recommends using it ahead of any client meeting.

A second component, client-review, serves a narrower occasion, the client review meeting. It pulls account data together into a concise format that is ready to use in the meeting. Its output contains a summary of portfolio performance, an analysis of the allocation, talking points and action items.

The two components overlap in timing, since both are used to prepare before people sit down together, but their descriptions emphasize different contents. The briefing pack names the history of the relationship and the state of the market, and it applies to prospects as well as clients. The review preparation names performance, allocation and the actions to take, and it is described for review meetings with clients.